**The `zoom` member and near-miss clicks**

`zoom` is one of the member tools in `computer_toolset_20260801`, Claude's computer use toolset, and it lets Claude inspect a region of the screen at full resolution. Keep it enabled, and implement it in your environment, when clicks land in the right area but miss the target. That symptom has three likely causes: the target is very small, detail was lost while downscaling a 4K+ source, or the aspect ratio was distorted. Alongside `zoom`, you can capture at lower DPI or crop to the relevant region, and you should preserve aspect ratio when resizing.